Most of the staff at Lucía's marketing agency have never opened a terminal. They all have Google accounts, and she wants them to click a button in the Claude app and log in through the browser.

That's in-app Google sign-in, a method Claude Desktop on 3P offers for Claude Models on Google Cloud (Anthropic managed), the Claude API that Anthropic operates and bills through Google Cloud. Each device needs Claude Desktop 19.28495.1 or later, and the method relies on a **Desktop app** OAuth client created in the Google Cloud project.

With that client's ID and secret copied, Lucía opens **Developer > Configure Third-Party Inference…** and sets **Credential kind** to **Interactive sign-in**. She fills in **Google OAuth client ID** and **Google OAuth client secret**, and leaves **Google OAuth scopes** empty. She also lists at least one full model ID under **Models**, such as `claude-sonnet-5-5`.